**Q: I found a file called `windows-reference.md` in Anthropic's knowledge-work-plugins repo. What is it for?**

It belongs to the partner-built Zoom plugin, a Claude plugin for planning, building and debugging Zoom integrations. Inside that plugin is a Meeting SDK skill, and the file sits at `partner-built/zoom-plugin/skills/meeting-sdk/windows/references/windows-reference.md` in the anthropics/knowledge-work-plugins GitHub repository. Its title is "Meeting SDK - Windows Reference", and it describes itself as a complete reference for the Zoom Meeting SDK on Windows that covers dependencies, Visual Studio setup and troubleshooting. In practice it lists system requirements, the tools and libraries to install, project settings for Visual Studio, an alternative CMake template and a config.json format.